**Q: Our company is on Claude Enterprise rather than Claude Console. Can I reuse the Admin API examples for inviting and removing people as they are?**

Use Anthropic's User management samples instead. The general Admin API examples that invite people, or that add, change, or remove members, are written for Claude Console organizations, where you run them with an access token in `ANTHROPIC_AUTH_TOKEN` and with `ANTHROPIC_API_KEY` unset. Claude Enterprise organizations are directed to the separate User management samples for those same tasks.

The Admin API does serve both organization types, but they differ in ways that affect member management. Claude Console has five organization-level roles (`user`, `claude_code_user`, `developer`, `billing` and `admin`), while Claude Enterprise has a different set that includes owners and a primary owner.